A land surveying firm is writing a short how-to for retiring old credentials, and the author is stuck on the last line: "Go to ___ and delete it." The credential is an Admin API key for the firm's Claude Enterprise organization, created by a colleague who has since left, and the crew-roster integration already uses its replacement.

Either of two places fills the blank. In claude.ai, open **Organization settings**, choose the page labeled **API** (https://claude.ai/admin-settings/api-access), and delete the key in the **Keys** section. The other place is the API keys page of admin.claude.com (https://admin.claude.com/api-keys).

The how-to should keep this as an explicit step. A key created in claude.ai does not expire, and the colleague's departure did not deactivate it, so its secret remains usable by anyone who has a copy.